**Full platform list for Claude's text editor tool**

*Filling in a vendor comparison sheet. Everywhere the Claude text editor tool works, please, with exact names.*

Seven platforms offer the text editor tool, which lets Claude view, create and edit text files:

1. Claude API
2. Claude Platform on AWS
3. Amazon Bedrock
4. Amazon Bedrock (bedrock-runtime)
5. Microsoft Foundry
6. Claude Models on Google Cloud (Anthropic managed)
7. Claude Models on Google Cloud (Google managed)

Give Amazon Bedrock and Amazon Bedrock (bedrock-runtime) separate rows, and do the same for the two Google Cloud offerings. The tool's status is stable on all seven, and each one provides it through the Messages API for all models.